**Q: One laptop was happily running Claude Desktop from our Enterprise Admin Console settings. IT pushed an updated MDM profile, the user relaunched, and now the console settings are gone. What happened?**

Check whether the new MDM profile contains a key that restricts the deployment mode. When a device's profile includes such a key, Claude Desktop on third-party (3P) ignores the Enterprise Admin Console. Having already moved to the console doesn't protect the device: one that switched to the console's configuration earlier stops using that configuration at its next launch, which matches what your user saw after relaunching. This is how an MDM profile can keep a device off the console even though the console itself needs no profile.